Before a board meeting, the finance lead of a travel agency needs a few quick answers: how much sits in the accounts, how that has moved, what a currency conversion rate looks like, and which customers and discount codes are on file. None of it involves changing anything.

The Airwallex plugin in the Claude marketplace lists lookup tools that match these questions by name:

```
get_account_balances
get_account_details
list_balance_history
get_fx_rate
list_billing_coupons
list_billing_customers
```

The first three concern the Airwallex account and its balances, and `get_fx_rate` concerns foreign exchange (FX) rates. The last two list billing coupons and billing customers. Airwallex's listing separately names checking current cash position across currencies as something users can ask Claude for in plain language.